The cold-start-interview skill of privacy-legal, a plugin in anthropics/claude-for-legal, restricts where Claude may get the content of the practice profile, the configuration that the plugin's commands read. The permitted inputs are the user's typed answers and three seed documents: the privacy policy, the data processing agreement template and one reference privacy impact assessment. The skill rules out `~/CLAUDE.md`, the user's personal Claude history, other conversations and ambient context. When something relevant is already visible in the current conversation, such as a company name mentioned earlier, Claude is told to ask before using it.